The product lead for a fitness coaching app is deciding how workouts over video should look. He wants his own layout instead of Zoom's standard meeting screen, the app ships to iPhones and Android phones from Flutter code, and coaches have asked for text chat and recordings. Those wishes match the conditions listed in Flutter Video Sessions, a use case in the partner-built Zoom plugin for Claude (GitHub repository anthropics/knowledge-work-plugins). It names three situations. The first is needing full control over UI/UX, meaning the interface and user experience, rather than the Zoom Meeting UI. The second is building iOS/Android mobile session experiences in Flutter. The third is needing helper-driven features such as chat, share, recording or transcription. His project fits all three.